**Deciding whether a single-project contractor gets Console sign-in**

A contractor assigned to one workspace on Claude Platform on AWS may ask for a way into the Claude Console. The session they would receive is organization-wide, so the deciding test is whether that person may view and act on the entire organization. If not, withhold the permission. It is named `aws-external-anthropic:AssumeConsole`, it enables federated sign-in from the service page in the AWS Console, and it cannot be bound to the contractor's workspace ARN because it takes `Resource: "*"`.